Every picture that a food bank's Python prototype sends to Claude Opus 5.5 is identical, no matter what the desktop donation tracker shows. The volunteer developer copied a sample handler and never swapped out its stand-in image.

In the computer use toolset (`computer_toolset_20260801`) on the Claude API, the `screenshot` action is answered with an image block rather than text. The Python handler returns a list containing that single block:

```python
def capture_screenshot() -> list[ImageBlockParam]:
    return [
        {
            "type": "image",
            "source": {
                "type": "base64",
                "media_type": "image/png",
                "data": PLACEHOLDER_PNG,
            },
        }
    ]
```

The structure is right and can stay. `PLACEHOLDER_PNG` is a fixed base64 string used only for illustration. A real executor, the code that performs Claude's actions, captures the screen at each call and puts that PNG, base64-encoded, in `data`. The image must already fit the model's size limits, because the API rejects an oversized one instead of downscaling it.